**Claude Tag is too chatty in one channel and too passive in another. One global switch, or can these differ?**

They can differ. How proactive Claude Tag is gets set per channel, on a range that runs from only replying when tagged to acting on its own. One channel can sit at the quiet end while another lets Claude step in unprompted.

To change it, ask Claude in the channel you want to adjust, for example by telling it to reply only when tagged. There is one exception: an admin can lock the setting, and when it's locked, asking Claude in the channel won't change it.